Hana, a backend engineer at a ticketing startup, uninstalled the old Anthropic agent package and installed its replacement. Her TypeScript files still begin with lines that pull `query`, `tool` and `createSdkMcpServer` from the package she just removed. She wonders whether those three names need changing too or only the path.

For this import, only the package path changes. When migrating from the Claude Code SDK to its renamed successor, the Claude Agent SDK, every import from `@anthropic-ai/claude-code` has to point to `@anthropic-ai/claude-agent-sdk`:

```typescript
// Before
import { query, tool, createSdkMcpServer } from "@anthropic-ai/claude-code";

// After
import { query, tool, createSdkMcpServer } from "@anthropic-ai/claude-agent-sdk";
```

Hana searches the whole repository for the old package string so that no file is missed. After that she checks `package.json` for a leftover entry and reviews the breaking changes introduced in v0.1.0.